A public library's book-blurb writer already measures each excerpt on the Claude API and shortens any that exceed a target length. A hosting change is coming, with Microsoft Foundry and Claude Platform on AWS as the candidates, and the developer has started drafting a word-count fallback in case the measurement disappears.

The fallback is unnecessary on either platform. Token counting, which gives the input token total of a message before sending, is available for the Messages API on Microsoft Foundry and on Claude Platform on AWS. Both cover all models, matching the Claude API.

One caution applies if the move also brings a model change. Claude Fable 5.2 uses the tokenizer introduced with Claude Opus 4.7 and counts roughly 30 percent higher than models before Claude Opus 4.7, depending on content. Excerpts should be recounted with the new ID, such as `claude-fable-5-2`.